**Protecting costly jobs from running twice**

A slow custom tool that charges money or alters state should check for existing work before it starts anything. If the job is underway, the tool returns that job, and if it has finished, the tool returns the saved output. The reason lies in async tools on the Claude API: in rare cases, Claude doesn't use the late result that the application sent for a running call and calls the tool again. A safe repeat call keeps that from causing a second run.